The daily re-read of Security posture activities, normally a once-a-day 15-day read of the Compliance API Activity Feed, sets `created_at.gte` (the earliest `created_at` to read) differently in two situations. If no start time of a completed re-read is on record, go back as far as you need, since the feed keeps activities for 6 years. If over a day has gone by since the latest recorded start, use the time 15 days before that start.